Every request to a funeral home's obituary-drafting tool carries three pages of house procedure, even when a staff member only asks about the chapel schedule. The developer, who runs `claude-sonnet-5` on the Claude API, wants that procedure present only when someone is drafting.

An Agent Skill handles this. A Skill is a directory with a `SKILL.md` file, and the main body of that file (Level 2: Instructions) is the place for procedural knowledge: workflows, best practices and guidance. The body stays on disk until a request matches the `description` in the file's YAML frontmatter. Claude then reads `SKILL.md` using bash, and the procedure enters the context window at that moment and no earlier.

On the Messages API, the developer lists the Skill's `type` and `skill_id` in `container.skills` and includes the code execution tool, whose container the Skill runs in.